**How to fetch every page of the legacy per-user cost report with curl**

These steps apply to the legacy Get Per-User Cost endpoint. Your organization must be on a Claude Enterprise plan, and your API key needs the `read:analytics` scope. For a new integration, use `GET /v1/organizations/analytics/cost` in the Usage and Cost Analytics API instead.

1. Request the first page, sending the key as a bearer token.

```bash
curl -G https://api.anthropic.com/v1/organizations/analytics/user_cost_report \
    -H 'anthropic-version: 2026-10-21' \
    -H "Authorization: Bearer $ANTHROPIC_API_KEY" \
    -d 'starting_at=2026-09-01T00:00:00Z'
```

2. Read the envelope. Next to the cost rows in `data`, the response carries `data_refreshed_at`, `has_more`, `next_page` and your organization's ID in `organization_id`.

3. Check `has_more`. If it is true, copy `next_page` into the shell variable `NEXT_PAGE` and send it as the `page` parameter. The value is an opaque cursor, so pass it along as received and leave every other parameter exactly as it was.

```bash
curl -G https://api.anthropic.com/v1/organizations/analytics/user_cost_report \
    -H 'anthropic-version: 2026-10-21' \
    -H "Authorization: Bearer $ANTHROPIC_API_KEY" \
    -d 'starting_at=2026-09-01T00:00:00Z' \
    --data-urlencode "page=$NEXT_PAGE"
```

4. Stop once `has_more` is false. At that point `next_page` is null.

5. Handle HTTP 410. A cursor can expire after the underlying data refreshes, and a request with an expired cursor returns 410. Pagination cannot resume from the middle, so go back to step 1 and begin again from the first page.